On an old laptop under someone's desk, a timer script starts an agent every Sunday night to check a museum's website for broken links and outdated exhibition dates. When the laptop sleeps, the check silently skips a week.

Claude Managed Agents can own the timing. On June 9, 2026, it gained scheduled deployments, which run sessions on a cron schedule without the developer managing their own scheduler. A cron schedule is a recurring time pattern, such as once a week at a set hour. The museum's developer creates a scheduled deployment for the link-checking agent with a Sunday-night schedule and retires the laptop script.

Failures need not be silent either. On June 30, 2026, webhooks for Claude Managed Agents were extended to the deployment and deployment run lifecycle, so the developer can react to a paused deployment or a failed scheduled run without polling.